Hotel guests describe lost belongings in rambling messages, and the front-desk app, written in C#, needs the item and the room as fields. Its code assembles the expected shape at runtime, so no class describes it. Structured outputs on the Claude API fit: Claude's response follows a JSON schema sent with the request. In the C# SDK, a raw schema is a `Dictionary<string, JsonElement>` assigned to `Schema` on a `JsonOutputFormat`, which sits in the `OutputConfig` of `MessageCreateParams`. `JsonSerializer.SerializeToElement(...)` builds each value. Every object needs `additionalProperties` set to `false`.

```csharp
using System.Text.Json;
using Anthropic;
using Anthropic.Models.Messages;

var client = new AnthropicClient();

var response = await client.Messages.Create(new MessageCreateParams
{
    Model = Model.ClaudeOpus5_6,
    MaxTokens = 1024,
    Messages = [new UserMessageParam { Content = "Extract the details: I left my scarf in room 212." }],
    OutputConfig = new OutputConfig
    {
        Format = new JsonOutputFormat
        {
            Schema = new Dictionary<string, JsonElement>
            {
                ["type"] = JsonSerializer.SerializeToElement("object"),
                ["properties"] = JsonSerializer.SerializeToElement(new
                {
                    item = new { type = "string" },
                    room = new { type = "string" },
                }),
                ["required"] = JsonSerializer.SerializeToElement(new[] { "item", "room" }),
                ["additionalProperties"] = JsonSerializer.SerializeToElement(false),
            },
        },
    },
});
```